To tie hook callbacks to particular tools in the Python Agent SDK (`claude-agent-sdk`), pair a tool name like `"Bash"`, or a pattern like `"Write|Edit"`, with the list of callbacks to run. The name or pattern goes in `matcher` (default `None`) and the `HookCallback` functions go in `hooks` (default an empty list), both fields of the `HookMatcher` dataclass.

```python
async def check_edit(
    input: HookInput, tool_use_id: str | None, context: HookContext
) -> HookJSONOutput:
    ...

edit_matcher = HookMatcher(matcher="Write|Edit", hooks=[check_edit])
```